Code that collects built-in tool results from Claude Managed Agents on Amazon Bedrock can miss some if it watches for only one event type. This holds whether the code lists or streams events, and whether it reads a whole session or a single session thread. A built-in tool call's result can arrive under either of two names, so a handler should accept `agent.tool_result` as well as `user.tool_result`.